**What should my MCP server's logs actually contain?**

*I've shipped plenty of services, but my Model Context Protocol (MCP) server logs are scattered one-off messages. What does a solid logging strategy look like here?*

Cover three areas.

**Structured logging:** keep formats consistent, include context, add timestamps, and track request IDs.

**Error handling:** log stack traces, record the context around each error, track error patterns, and monitor recovery.

**Performance tracking:** log how long operations take, monitor resource usage, track message sizes, and measure latency.

Mind the destination too. A local server on the stdio transport should log to stderr, not stdout, because stdout output interferes with protocol operation. On Streamable HTTP the client doesn't capture stderr, so use your own log aggregation or OpenTelemetry.